Catching `rm -rf` regardless of how much whitespace separates the two parts takes a short regex:

```
rm\s+-rf
```

Here `\s+` stands for one or more whitespace characters between `rm` and `-rf`. The hookify plugin in anthropics/claude-plugins-official applies this pattern to `bash` events and sets `action: block` for any match, in its example rule `block-dangerous-rm`.